**The command-development skill on integrating plugin components**

The command-development skill belongs to the plugin-dev plugin in the GitHub repository anthropics/claude-plugins-official. It teaches how to write Claude Code slash commands, which are Markdown files holding a prompt that Claude executes when the command is invoked. One of its topics is integration: "Commands can integrate with other plugin components for powerful workflows." The components it covers are agents, skills and hooks. A command can launch a plugin agent, draw on a plugin skill, or be designed to work alongside the plugin's hooks.